A study nurse keeps getting the same calls: what to do after forgetting a dose, and how long a mixed vial can sit before injection. She wants the next protocol to settle these in writing. Section 6.1.2 of the FDA Clinical Protocol Template, included in the clinical-trial-protocol skill of Anthropic's anthropics/healthcare repository, asks for exactly this. Any specific instructions to participants about when or how to prepare and take doses should be described, including how delayed or missed doses are handled. The subsection also calls for any specific instructions or safety precautions for administering the study intervention. If appropriate, it asks for the maximum hold time before administration once the product has been thawed or mixed. She sends these items to the protocol author as a checklist for 6.1.2.